A solar installer's design assistant, running on Claude Fable 5.2, works through a roof layout over many turns. Midway through one session, a supplier adds a tool to its remote server, and the next request returns a 400 although the app sent nothing unusual.

This follows from how the beta MCP connector, which lets Claude call tools on a remote MCP server from the Messages API, interacts with conversation history. Claude Opus 5.6, Claude Sonnet 5.6, Claude Fable 5.2 and Claude Mythos 5.2 count a change to a server's tools as a history edit, so the following request can fail.

Multi-turn code should pin the tool list. On the Claude API and Claude Models on Google Cloud (Anthropic managed), send beta `mcp-client-2026-09-15` instead of `mcp-client-2025-11-20` on every request, and return each assistant message unchanged, including its `mcp_tool_listing` blocks.